Meltwater is a plugin listed on the Claude marketplace at claude.com/marketplace/plugins/meltwater. Its listing sums it up in one line: "Search and analyze billions of news articles and social posts." The page carries an "Add to Claude" button for the plugin. An active Meltwater subscription is required to use it.